**First day with Claude Opus 5.6: a smoke test that shows it reasoning?**

*I've installed `@anthropic-ai/sdk` and created a client. I'd love one small call where the model works hard on a sum and I get to see the thinking.*

This TypeScript request to the Claude API does that:

```typescript
const response = await client.messages.create({
  model: "claude-opus-5-6",
  max_tokens: 16000,
  thinking: { type: "adaptive", display: "summarized" },
  output_config: { effort: "high" },
  messages: [{ role: "user", content: "What is 27 * 453?" }],
});
```

Two settings change the defaults. Opus 5.6 returns empty thinking text unless you opt in with `display: "summarized"`, and it runs at `medium` effort unless `output_config` says otherwise. The `type: "adaptive"` part matches what Opus 5.6 always does. In `response.content`, the reasoning arrives in `thinking` blocks and the answer in `text` blocks.